`/legal-builder-hub:skills-qa` is the design review command in Anthropic's Claude for Legal repository, provided by the `legal-builder-hub` plugin. Community legal skills go through it just as the first-party plugins do. The README advises anyone who builds for lawyers to run this QA against their own skill before publishing:

```
/legal-builder-hub:skills-qa
```